A finished session in the Claude Managed Agents beta can be either deleted or archived, a choice that agents lack because they have no delete. Deletion is DeleteSession, `DELETE /v1/sessions/{session_id}`, and archiving is ArchiveSession, `POST /v1/sessions/{session_id}/archive`. Starting a new session takes CreateSession, `POST /v1/sessions`. Paging through sessions takes ListSessions, `GET /v1/sessions`. Reading one session's details is GetSession, `GET /v1/sessions/{session_id}`, and changing it is UpdateSession, a `POST` to that same path.